The List Plugin Shares endpoint of the Claude Plugins API (`GET /v1/organizations/plugins/{plugin_id}/shares`) accepts two kinds of credential. One is an Admin API key that holds either the `read:plugins` scope or the `read:org_audit` scope. The other is a Compliance Access Key with the `read:compliance_org_data` scope, and that scope is accepted only while the Compliance API is enabled. The endpoint, like the rest of the Plugins API, is for Claude Enterprise organizations only and excludes those with HIPAA readiness enabled.